**Code review: curl check of a service account's workspace membership (Claude API)**

The change under review adds this command, which calls the Get Service Account Workspace Member endpoint of the beta organization API:

```bash
curl https://api.anthropic.com/v1/organizations/workspaces/$WORKSPACE_ID/service_accounts/$SERVICE_ACCOUNT_ID \
    -H 'anthropic-version: 2026-10-21' \
    -H "Authorization: Bearer $ANTHROPIC_API_KEY"
```

**URL and method.** The path matches `/v1/organizations/workspaces/{workspace_id}/service_accounts/{service_account_id}`, and the endpoint is a GET that retrieves the service account's membership in the workspace. No change is needed.

**Path parameters.** The order is right: the workspace ID fills `workspace_id` after `workspaces/`, and the service account ID fills `service_account_id` after `service_accounts/`. Each is a string. Both variables must be set before the command runs, since both IDs form part of the path.

**Headers.** Sending `anthropic-version: 2026-10-21` is fine; that header is an optional string. The author asked whether `anthropic-beta` must be added because the endpoint belongs to the beta organization API. It is optional too, an array of AnthropicBeta values, so leaving it out is valid.

**Credential (blocking).** The pull request description says `ANTHROPIC_API_KEY` will hold the team's Admin API key. That has to change before merging, because this endpoint does not take Admin API keys. The bearer value must be an OAuth access token with the `org:admin` scope. Please populate the variable with such a token and add a comment saying so, since the variable's name suggests otherwise.